An integration that tries to create a channel with the Zoom Team Chat API can be stopped by Zoom admin policies. Whether channel creation is available therefore depends partly on account policy and not only on what the API supports. This caution, worded "Admin policies may prevent channel creation", comes from the team-chat skill of the Zoom plugin, a Claude plugin for planning, building and debugging Zoom integrations that sits under partner-built in the anthropics/knowledge-work-plugins GitHub repository.